`tool_functions` is a Python dictionary in the Claude Cookbook tutorial on Programmatic Tool Calling (PTC), published November 24, 2025. Its keys are the tool names defined for the Claude API, and its values are the Python functions that implement them, so the application can run whichever tool Claude requests.

```python
tool_functions = {
    "get_team_members": get_team_members,
    "get_expenses": get_expenses,
    "get_custom_budget": get_custom_budget,
}
```